**A sign-in today is available to Claude later**

Logging in to a site for one task gives Claude access to that account in later Cowork sessions on the same computer. The saved login ends when it expires or when browsing data is cleared. Sites dealing with money or personal information therefore call for particular deliberation. This is how sign-ins behave in the built-in browser, the browser that comes with Claude Desktop.